A developer of a real estate listing writer is building an alert for failures in the agent's sandbox scripts. Her first version watches only for status 403, since that is the error she has read about.

The alert needs a wider net. In Claude Managed Agents (beta, header `managed-agents-2026-04-01`), a Claude API call rejected under the restrictions for cloud sandboxes with `limited` networking returns a 400, 403, or 404 error. The 403 she knows comes from one case, a Messages API call made with another Claude organization's key, and it carries this message:

```text
Access restricted by network policy. Contact IT Administrator.
```

Her alert should cover all three status codes and record the message text, which helps match an error to its call. Before December 14, 2026, the API accepts that Messages API call, so she should move it out of the sandbox even if the alert stays quiet.